**I'm new to trial operations. When do monitors actually visit a site under the plan that Anthropic's clinical-trial-protocol skill drafts?**

The skill, which lives in the anthropics/life-sciences repository, lays out three kinds of visit. A site initiation visit takes place before the first participant is enrolled. Periodic monitoring visits follow, with a frequency based on risk and enrollment rate. A close-out visit comes after the last participant completes the study.

For the periodic visits, the clinical-trial-protocol skill gives a range for each risk level. High-risk studies are visited monthly or quarterly, moderate-risk studies quarterly or semi-annually, and low-risk studies semi-annually or annually.